The developer of a travel-itinerary planner looks at her monthly Claude API invoice and decides to move to a cheaper model. She has never tested whether her current model could do the same job while thinking less.

That test comes first. On Claude models that expose an effort parameter, the recommended order for cutting cost is to sweep effort before touching the model. Effort, set through `output_config.effort`, scales how much the model thinks and how deep its tool calling goes, while the model itself stays the same.

She should confirm that her model exposes effort and which levels it accepts with her `thinking` setting. Then she runs her sample itinerary requests at each accepted level and compares pass rate and cost per completed task. Lower effort still trades capability for cost, so the eval decides. Model choice is considered after those results are in.